**One handler for every file in a workspace**

Technical writer Jonas wants any file in his team's documentation workspace to be readable through his Model Context Protocol (MCP) server, with a single piece of code. He needs a resource template, a URI pattern with variables. In the TypeScript SDK, he imports `ResourceTemplate` and passes an instance to `server.registerResource` where a fixed URI would go. The handler receives the template variables as its second argument:

```typescript
import { ResourceTemplate } from "@modelcontextprotocol/sdk/server/mcp.js";

server.registerResource(
  "file",
  new ResourceTemplate("file:///{path}", { list: undefined }),
  { name: "File", description: "Read a file from the workspace" },
  async (uri, { path }) => ({
    contents: [{ uri: uri.href, text: await fs.readFile(path, "utf8") }],
  }),
);
```

With fastmcp in Python, the template goes in the decorator and the variable becomes a function parameter:

```python
@mcp.resource("file:///{path}")
def read_file(path: str) -> str:
    return Path(path).read_text()
```

Anthropic's `build-mcp-server` skill shows both versions.